Museums of every size, about 500 of them, use a caption-generating feature that runs on Claude Platform. The developer dreads vetting each museum and creating hundreds of identity records before offering enterprise safeguards.

Most of that work is unnecessary, because the feature is classified as a non-promptable offering. On Claude Platform, such an offering can serve all of its end customers (your own customers, here the museums) with Enterprise Frontier Safeguards (EFS). One user profile marked as non-promptable can cover them.

The exception is end customers who store their own safety data and review their own Safety Cases. They must be eligible, and each needs a separate user profile. If three museums work that way, the total is four profiles: one shared and three separate.

On a cloud platform, including Claude Platform on AWS, ask your account team which requirements apply before creating any user profiles.